The `add` method under `client.organization.workspaces.members` places an organization member in a Claude Platform workspace and assigns a role in the same Admin API call. In the Anthropic Python SDK the workspace ID is the positional argument, with `user_id` and `workspace_role` passed by keyword. The returned member object includes `user_id` and `workspace_role`. Admin API credentials are required, such as an `org:admin` access token in `ANTHROPIC_AUTH_TOKEN` with `ANTHROPIC_API_KEY` unset.

```python
import anthropic

client = anthropic.Anthropic()

member = client.organization.workspaces.members.add(
    "wrkspc_01JwQvzr7rXLA5AGx3HKfFUJ",
    user_id="user_01WxYzAbCdEfGhJkMnPqRsTu",
    workspace_role="workspace_developer",
)
print(member.user_id, member.workspace_role)
```